If a Claude Managed Agents (beta) session with async tools starts answering your `user.message` events with status 400, one cause to check is spending. The session may have hit its limit, and the remedy is either a larger limit or no limit at all. This limit is the session's budget, whose amount is expressed in cents, so the value "500" means $5.